**Q: Suppose I ask a Claude Managed Agents coding agent to fix one bug. What do I call that run, and what comes back to my app while it works?**

That run is a session. The Claude Managed Agents beta defines a session as one running instance of an agent inside an environment, performing a specific task and generating outputs. The agent is the model, system prompt, tools, MCP servers and skills, and the environment configures where the session runs. Fixing the bug is the session's task.

The messages that your application and the agent exchange are called events. They include user turns, tool results and status updates. Your request to fix the bug is a user turn, and a status update about the work is an event too.